Dmitri writes tooling for a newsroom. His research tool first collects sources and then drafts a report, and editors hear nothing between those two slow steps. He wants both a status line and a numeric update at each stage.

A Model Context Protocol (MCP) tool written with the Python MCP SDK can send logging and progress notifications from inside its body. The tool is an async function with a `context: Context` parameter, and it awaits the notification methods between steps:

```python
@mcp.tool(name="research", description="Research a given topic")
async def research(
    topic: str = Field(description="Topic to research"),
    *,
    context: Context
):
    await context.info("About to do research...")
    await context.report_progress(20, 100)
    sources = await do_research(topic)

    await context.info("Writing report...")
    await context.report_progress(70, 100)
    results = await generate_report(sources)

    return results
```

Here `context.info()` sends log text, `context.report_progress()` sends current and total values, and the SDK provides the context automatically.